**What a dynamic workflow script does**

The orchestration script of a Claude Code dynamic workflow is JavaScript that Claude writes and the Workflow tool's runtime executes. It has three jobs. First, it spawns subagents (separate Claude Code agents that each handle part of the task), either in parallel or in stages. Second, it keeps what they return in variables. Third, it applies the logic that connects the steps, such as filtering, loops and verification passes, in plain code. The feature requires Claude Code CLI v2.1.154 or later.